**In web work I optimize performance as I go. Does that habit carry over to Claude prompts?**

Hold the speed work back at first. With Claude, it's better to begin by engineering a prompt that works well with no constraints on the model or the prompt. Latency reduction strategies come afterward: choosing a faster model such as Claude Haiku 5.5, trimming prompt and output tokens, and streaming responses.

The reason is that reducing latency prematurely might keep you from discovering what top performance looks like. If you restrict the model and the prompt length from the start, you may never see the best output that your task could get, which leaves you without a reference for judging later changes.